Race calendars change constantly, so a running club's season-planning agent has to look up organizers' pages itself. Until now, a coach has been copying dates into a spreadsheet and uploading it by hand.

Claude Managed Agents (beta) offers two tools for this, `web_search` and `web_fetch`, within the `agent_toolset_20260401` toolset. A research agent that needs the web turns them on by name: each gets an entry of the form `{"name": ..., "enabled": True}` in the toolset's `configs` list. Beside it, `default_config` sets the toolset's default permission policy, here `{"type": "auto"}`. In the Python SDK, this is the `tools` argument of `client.beta.agents.create`:

```python
tools=[{"type": "agent_toolset_20260401",
        "default_config": {"permission_policy": {"type": "auto"}},
        "configs": [{"name": "web_fetch", "enabled": True},
                    {"name": "web_search", "enabled": True}]}],
```

If the agent delegates to copies of itself through a `{"type": "self"}` roster entry, those copies have the same tools.